**I saw `"^/docs(/|$)"` in a Claude Tag Bundle Domain and can't read regex well. What paths does that match?**

That string appears in `path_patterns` in the example response for the Claude API's beta Create Bundle Domain endpoint, where a Bundle Domain is a Bundle's allow or block network rule. It is an RE2 regular expression that matches `/docs` itself and any path beginning with `/docs/`.

```json
"path_patterns": ["^/docs(/|$)"]
```

The `^` anchors it to the start of the path. This matters because a pattern can otherwise match anywhere in the path. The group `(/|$)` requires either a slash or the end of the path after `docs`, so `/docs/intro` matches and `/docsearch` does not. When `path_patterns` is null, the default, the rule covers every path.